**Exit, reset, or restore: Claude Code's choices for an unreadable config file**

A `claude -p` run that exits over its configuration, and an interactive session that asks you to pick a recovery path, can have the same cause. Interactively, Claude Code lets you exit to fix the file or reset to the default configuration, and it offers to restore a backup if a usable one turns up. With `-p`, exiting is the default. One case avoids both outcomes: a blank file with no backup to restore, where Claude Code starts on default settings. All of this applies when `~/.claude.json` can't be parsed.